A 30/60/90-day cash forecast, a set of named risk flags, a summary in chat and an XLSX spreadsheet are what an owner gets from the opening coverage check before payroll. They are produced by the `cash-flow-snapshot` skill from two inputs, the forecast horizon and the payroll date. Because that skill owns the math, confidence bands and CSV fallback, none of it is to be recreated by the caller. The caller here is Step 1 of plan-payroll in Anthropic's Small Business plugin.